The regional manager of a chain of bakeries wants to know which stores sold the most bread last month. The numbers live in the company's Snowflake account, but he has never written a database query, and the analyst who usually writes them is busy.

With the Snowflake MCP server, a user can execute SQL queries by using natural language. SQL is the query language used to pull answers out of database tables, and here the manager can state his question in ordinary words rather than write the query himself. The server's listing in the Claude marketplace presents this as the way it widens access, describing it as "making analytics accessible to all including business users." A bakery manager with no SQL background is the kind of business user that claim refers to. The server is added from the marketplace listing titled "Snowflake" through its Add to Claude button.